A programming instructor wants to run her students' submissions automatically, but she doesn't trust unknown code on her own machine and would like a throwaway computer for each run. Her colleague has a similar need: a safe, temporary place for an AI agent to work.

Railway, the cloud provider listed in the Claude Marketplace, offers sandboxes for these cases. A Railway sandbox is an isolated, short-lived Linux VM, or virtual machine, and Railway names three uses for it: agents, builds and untrusted code. Railway says a sandbox can be created in seconds. The instructor's student submissions fall under untrusted code, and her colleague's work falls under agents. In both cases the code would run inside an isolated VM that is meant to exist only briefly, rather than on a personal computer.